**Will colleagues download every nested repository?**

Priya maintains a repository of Claude Code plugins for a robotics lab. It pulls in several other repositories as git submodules, some of them huge, and she worries that each colleague who registers it will download them all.

Her repository is a plugin marketplace, a catalog defined by `.claude-plugin/marketplace.json`. When someone adds a marketplace, Claude Code clones the repository and fetches only the git submodules that hold plugin files. This requires Claude Code v2.1.295 or later.

As the owner, Priya decides which submodules are fetched by where she puts each plugin. A plugin in a subdirectory brings the submodules inside its directory and a submodule that contains it. A plugin at the marketplace root brings every submodule in the repository once one of its files refers to a path inside any of them.